**Where does the new value for `tunnel.connectTokenSecret` come from?** *Helm, Claude Enterprise MCP tunnel, replacing a leaked connect token that we store ourselves.*

From `kubectl`, which prints the name when you create the replacement Secret:

```bash
(
  printf 'Connect token: '; read -rs TOKEN; echo
  [ -n "$TOKEN" ] && printf %s "$TOKEN" |
    kubectl -n mcp-tunnel create secret generic "tunnel-connect-$(date +%Y%m%d%H%M)" \
      --from-file=connect-token=/dev/stdin
)
```

The name is `tunnel-connect-` followed by a timestamp, and the token sits under the key `connect-token`. Record the old name from your values first, then set `tunnel.connectTokenSecret` to the printed name and apply the change. If your install has another name, use it in place of `mcp-tunnel`. Don't set the old name again afterward, because that Secret holds the leaked token.